A QA lead, Bjorn, reads through his team's agent conversations and wants to flag the ones that deserve a second look, then remove the flag once they are checked. So far he has been pasting IDs into a text file.

The Claude Agent SDK for Python covers this with `tag_session()`, included since `claude-agent-sdk` v0.1.51. A tag is a single string attached to a session, and the product decides what it means: "archived", "needs-review" and "favorite" are typical choices. Passing `None` in place of the string clears it. `list_sessions()` exposes the value as `tag`, so filtering is an ordinary comparison.

```python
from claude_agent_sdk import list_sessions, tag_session

PROJECT_DIR = "/path/to/project"
sid = list_sessions(directory=PROJECT_DIR)[0].session_id

tag_session(sid, "needs-review", directory=PROJECT_DIR)
queue = [s for s in list_sessions(directory=PROJECT_DIR) if s.tag == "needs-review"]

tag_session(sid, None, directory=PROJECT_DIR)  # clear the tag
```